**Tool confirmation payload for Claude Managed Agents, C#. Bool or string?**

`Result` takes a string, either `"allow"` or `"deny"`, and `ToolUseID` names the paused call. Map your boolean decision onto it:

```csharp
Task Confirm(string id, bool allowed) =>
    client.Beta.Sessions.Events.Send(session.ID, new()
    {
        Events =
        [
            new BetaManagedAgentsUserToolConfirmationEventParams
            {
                ToolUseID = id,
                Result = allowed ? "allow" : "deny",
            },
        ],
    });
```

The value of `allowed` has to come from a real decision: a person who looks at the call, or a rule that you wrote. Never hard-code it to `true` so that every paused call goes through. When a Claude Managed Agents (beta) run has nobody watching it, send `"deny"`.